**Compaction and model request events**

`agent.thread_context_compacted` is an event on the Managed Agents session stream in the beta Claude API. It indicates that context compaction, meaning summarization, occurred during the session. Two other events on the same stream mark the boundaries of a model request. `span.model_request_start` is emitted when the agent initiates the request, and `span.model_request_end` is emitted when the request completes.